**Q: I want one Claude Managed Agents agent to do the whole job, but get a second opinion on its plan. Is that a subagent? Who pays what?**

That's an advisor. Under multiagent orchestration (beta), the session's primary thread can consult an advisor model mid-turn for guidance and then carry on doing the work itself. It fits when a single agent should own the task but have another model's judgment at key moments, such as planning an approach or a final review.

Keep these conditions in mind:

- The primary thread is the only one that can consult the advisor.
- Consultations are billed at the advisor model's rates.
- Advisor models are not available on Amazon Bedrock.